InvokeModel or Converse is the deciding choice for `bedrock-runtime` users on Amazon Bedrock who want to give Claude a new system instruction midway through a conversation, because only InvokeModel allows it. The capability has stable status there and on Amazon Bedrock, Microsoft Foundry, Claude Platform on AWS, the Claude API and both Google Cloud offerings (Claude Models on Google Cloud, Anthropic managed and Google managed). It works by appending a `role: "system"` entry to `messages` on a supported model, and its name is mid-conversation system messages.